**invoice-chase: not using `shopper_email`**

The invoice-chase skill in Anthropic's small-business plugin acknowledges that the Airwallex tool `create_payment_link` takes a `shopper_email` parameter, which emails the link from Airwallex. The skill tells Claude not to use it for invoice reminders. Its reason is that "the reminder is the owner's message, in the owner's voice, from the owner's mailbox."